**How wide should the DCF sensitivity ranges be in the initiating-coverage skill? I've seen ±1% on everything elsewhere.**

The two inputs get different widths. The Task 3 valuation workflow of the initiating-coverage skill, in Anthropic's anthropics/financial-services repository, says the sensitivity analysis for the discounted cash flow (DCF) model should cover realistic ranges: ±200-300 basis points for WACC (the weighted average cost of capital) and ±100 basis points for terminal growth. A basis point is one hundredth of a percentage point, so ±1% matches the terminal growth range but is too narrow for WACC, which should move 2 to 3 percentage points either way. Task 3's success criteria also ask for comprehensive DCF sensitivity analysis in 2-way tables, which vary two inputs at once.